**Q: I read somewhere that Claude Code opens `.npmrc` and `.envrc` for its usage data. Is that still true?**

That information is out of date. Claude Code did open files such as `.npmrc` and `.envrc` for usage data, in order to see whether your repository uses a private package registry or a secrets manager. Version 2.1.359, released January 5, 2027, changed it to no longer open those files for that purpose.

The change was specifically about opening these files for usage data. To see whether your installation is on 2.1.359 or later, run:

```
claude --version
```